A shift-scheduling assistant for restaurants needs to know the current time, so its developer formats the clock into the system prompt on every call. The long staffing rules in that prompt never seem to be read from the prompt cache.

Turning on cache diagnostics in the Claude API, by passing the prior response's `id` as `diagnostics.previous_message_id`, yields a `cache_miss_reason` of type `system_changed`. The `system` parameter differs from the previous request. Timestamps, request IDs and other per-request values interpolated into the system prompt are the typical cause.

The repair is to make the system prompt a byte-stable constant and move the changing value into the `user` message that is about to be sent. In Python:

```python
SYSTEM = "You schedule restaurant shifts. <rules>...</rules>"  # never changes
messages.append(
    {"role": "user", "content": f"Current time: {now}\n{question}"}
)
```

Here `now` and `question` are the app's own per-turn values.